The compute bill for a genomics assistant built on the Claude Messages API keeps climbing after researchers abandon their sequence alignments. The developer already writes a message into the conversation saying that each abandoned alignment failed, and assumed that this ended the job.

The assistant uses async tools: a slow call first gets a `tool_result` with `status: "running"`, and a later `tool_result` for the same call carries the outcome. A `failed` result closes that call in the conversation:

```json
{
  "type": "tool_result",
  "tool_use_id": "toolu_01",
  "content": "Job 31: This tool call was stopped before it finished. Its outcome is unknown.",
  "status": "failed"
}
```

This block informs Claude that the call is over and does nothing more. The application runs the work, so the alignment continues on the cluster until the application's own code stops job 31. The cancel handler needs both steps: stop the job, and add the `failed` result to `messages`.